**Why edits appeared without an approval step**

If an indicator like `+12 -1` shows up in a Claude Code session and your files have already changed, Claude applied the edits directly and is offering them for review in the diff view. That behavior belongs to two settings, **Auto** and **Accept edits**. Both are values of the permission mode, which you can check in the row beneath the prompt box of the Claude desktop app's Code tab.